**A broken link to an MCP Skills, Tasks or Server Card specification**

If a default-branch link to the specification of a Model Context Protocol (MCP) extension in `ext-skills`, `ext-tasks` or `ext-server-card` stops resolving, the file has a new home in `specification/beta/`. GitHub does not redirect a moved path, although links to a tag or commit keep working. The relocation leaves each extension's identifier and its behavior on the wire as they were. All three were assigned the Beta stage by SEP-3392, the Extension Lifecycle proposal created on 2026-09-25.